**`BetaManagedAgentsCustomTool`**

`BetaManagedAgentsCustomTool` is a custom tool as it appears in the `tools` array of a Managed Agents agent returned by the Claude API (`POST /v1/agents`, beta header `managed-agents-2026-04-01`). It has `type: "custom"`, a `name`, a `description` and an `input_schema`. The `input_schema` is JSON Schema for the tool's input parameters: its `type` is `"object"`, `properties` is an optional map or null, and `required` is an optional array of strings or null. The name and description below are illustrative:

```json
{
  "type": "custom",
  "name": "lookup_order",
  "description": "Look up an order by ID.",
  "input_schema": {
    "type": "object",
    "properties": { "order_id": { "type": "string" } },
    "required": ["order_id"]
  }
}
```